**Pre-restore shutdown list for self-hosted Claude Managed Agents**

The pre-restore shutdown on a self-hosted Claude Managed Agents server covers your own workers, the applications that call the server, and whatever starts sandboxes. On Docker Compose that last item is the `sandbox` service. On Kubernetes, scale every `cma-dispatcher` Deployment to 0; pods keep running afterwards, so stop each sandbox that you suspect individually. Where Argo CD or a similar tool manages the deployment, disable its automated sync, which could otherwise revert your changes and restart stopped parts. Re-enable it only when everything runs again and the tool's source matches what you deployed.